"The job says it's busy, but every worker is resting." That bug report reaches the developer of an escape-room puzzle generator, who suspects a stale cache.

Nothing has to be stale. In Claude Managed Agents (beta), each agent works in a session thread, and the session's `status` (`Status` in C# and Go) aggregates all agent activity. It is `running` whenever at least one thread is `running`. In addition, a workflow run that is still running can keep the session `running` even while none of its threads is working, which matches what the tester saw.

The opposite state has its own condition: the session is `idle` when no thread is working and a thread waits on the client. A busy indicator computed only from individual threads can therefore disagree with the session. The generator's indicator should read the session's `status` directly.